Lucía is preparing her marketing agency's desktop rollout on Microsoft's cloud. A teammate mentions that the model can be hosted in two places, and she wants to know where that decision gets made.

Her rollout is Claude Desktop on third-party (3P) mode, which routes model inference through a configured provider, here Microsoft Foundry. Foundry offers Claude models in two hosting options, named Hosted on Azure and Hosted on Anthropic. Lucía chooses one when she configures the model deployment in Microsoft Foundry. Hosted on Azure runs inference in an Anthropic-operated service on Azure infrastructure, not in her agency's Azure tenant. Hosted on Anthropic sends prompts and completions to Anthropic's own infrastructure for inference. Whichever she selects, Anthropic operates the Claude models and handles conversation data as an independent processor for Microsoft.